A volunteer building a neighborhood tool-lending library has just finished registering it for login with Claude accounts. She needs the app's identifier for her code, wonders whether to hide it, and has a small wrench logo waiting to go somewhere.

All three answers are on the new OAuth app's page in the Claude Console, where signing in with Claude (a beta feature) is managed. The identifier is the client ID. It is shown on that page for her to copy, and it is public, so it doesn't need hiding.

The logo belongs on the **Appearance** tab, in this order:

1. Add the app's homepage.
2. Click **Save changes**.
3. Upload the logo.